Two engineers on a media team need live media from Zoom meetings in their services. One writes Python and Go, the other writes C++, and they want to know which Zoom library each should open. The Zoom product for this is RTMS, short for Real-Time Media Streams. The Zoom plugin for Claude, in Anthropic's knowledge-work-plugins repository, lists official Zoom repositories for both languages. The Python and Go engineer gets `zoom-rtms`, a cross-platform RTMS wrapper for Node.js, Python and Go. Its listed name differs from its address: the link goes to github.com/zoom/rtms. The C++ engineer gets `rtms-sdk-cpp`, the C++ RTMS SDK, also named `librtmsdk`, at github.com/zoom/rtms-sdk-cpp.